**A block that arrives after `canUseTool` has answered**

Once an app's `canUseTool` callback has answered, a later block caused by a failed hook callback no longer counts. The block must come first to take effect. This ordering rule in the Claude Agent SDK applies to matchers set with `onFailure: "block"` (TypeScript Agent SDK from v0.3.317) or `on_failure="block"` (Python Agent SDK from v0.2.177) on one event, `PermissionRequest`.